**From the agent's side, does a rejection by my reviewer look the same as one by the platform? This is on Claude Managed Agents.**

They are two different kinds of denial. When your client rejects a paused call, it sends a `user.tool_confirmation` event with `"result": "deny"` and can add a `deny_message`. The agent receives that text as the rejected tool result, so it can adjust its approach:

```json
{ "type": "user.tool_confirmation", "tool_use_id": "sevt_def456", "result": "deny", "deny_message": "Read .env.example instead" }
```

The other kind comes from the server. Under the `auto` permission policy, a call evaluated as high-risk does not run, and the agent gets the error tool result `Permission to use {tool_name} has been denied.` with `is_error: true`. The session keeps running after that denial, and your client cannot override it.